**Q: Why did Intercom pick Claude for Fin?**

Anthropic's case study on Intercom gives three reasons, reached after Intercom analyzed millions of real customer conversations. The first was performance: Claude consistently outperformed other models in Intercom's evaluations, though the case study does not name the Claude version tested. The second was enterprise-grade reliability at global scale, with Fin, Intercom's AI support agent, handling millions of support queries daily. The third was the strategic partnership with Anthropic. Fergal Reid, VP of AI at Intercom, said, "We switched to Anthropic because its Claude models are the best at providing high-quality answers to our customers at scale."